A shared Claude Science chat is limited to its messages for two groups of recipients: people outside your organization, and anyone you share with from an individual plan. They can read the conversation, but they can't open its figures, tables, or other files. On Team and Enterprise plans, sharing a chat outside the organization also needs **Share chats externally** turned on, and that setting is off by default.